**`additionalDirectories` and other August 2025 Claude Code SDK additions**

`additionalDirectories` is an option for searching custom paths that the Claude Code SDK gained in version 1.0.82 (August 16, 2025), alongside request cancellation support. Session support and permission denial tracking had arrived two days before, in 1.0.77 (August 14, 2025). Custom tools as callbacks followed in 1.0.94 (August 27, 2025). In version 2.0.0 (September 29, 2025) the SDK was renamed the Claude Agent SDK.